Scrolling through sign-in records, an operations engineer named Hana sees the load balancer's address on every entry instead of each developer's. The records come from Claude apps gateway, the private endpoint between Claude Code and Amazon Bedrock.

The setting she needs is `listen.trusted_proxies` in `gateway.yaml`, which lists the front end's source ranges. The gateway honors `X-Forwarded-For` only when the TCP peer is in this list, then walks the chain past trusted hops. Per-IP sign-in rate limits and audit events then record developer IPs.

```yaml
listen:
  trusted_proxies: [<your-alb-subnet-cidrs>]
```

In Anthropic's AWS example, which is not a supported production deployment, the front end is an internal Application Load Balancer, so the value is its subnets' CIDRs. That trusts every host in those subnets as a proxy. Hana keeps the corporate CIDR from overlapping them and doesn't share them with untrusted workloads that could spoof client IPs.